**Allowed values for `ref` in repository validation**

`ref` names the branch, or the full 40-character commit SHA, that `validate_repository` reads in the Claude Enterprise Plugins API. The field is optional. When supplied as a string it must be non-empty, no longer than 255 characters, free of `..`, and built only from ASCII letters, digits, `.`, `_`, `-`, `+` and `/`. Breaking any of these rules fails the request with `400`. A value that meets them but matches no branch in the repository is handled differently: the call succeeds, `valid` is `false`, and `manifest_error` says the branch was not found.